The code execution tool, Claude's sandbox for Bash commands and file operations in the Claude API, supports these model IDs:

- Fable: `claude-fable-5-2`, `claude-fable-5-1`, `claude-fable-5`
- Mythos: `claude-mythos-5-2`, `claude-mythos-5-1`, `claude-mythos-5`, `claude-mythos-preview`
- Opus: `claude-opus-5-6`, `claude-opus-5-5`, `claude-opus-5`, `claude-opus-4-8`, `claude-opus-4-7`, `claude-opus-4-6`, `claude-opus-4-5-20251101`
- Sonnet: `claude-sonnet-5-6`, `claude-sonnet-5-5`, `claude-sonnet-5`, `claude-sonnet-4-6`
- Haiku: `claude-haiku-5-5`, `claude-haiku-4-5-20251001`

That makes twenty supported models across five model families.